**Web search tool and the prompt cache**

The web search tool on the Claude API is a server tool, and switching it on or off between requests has a prompt caching cost. The prompt cache follows a prefix hierarchy of `tools`, then `system`, then `messages`, where a change at one level also invalidates everything after it. Enabling web search, or disabling it, invalidates the system cache and the messages cache. Editing a tool definition reaches further, since that change invalidates the entire cache: tools, system and messages.